No one tells the MCP server to stop when a long call in Claude Managed Agents (beta, async tools) runs out its time limit of up to 24 hours. The same is true if the MCP server rejects a status check or the checks fail repeatedly. Anthropic's server closes the call with an error result, while the job might go on to finish remotely. These are the no-cancel cases for an MCP Task, a call that can exceed the usual MCP tool limit.